**`trajectory/scores.tsv`**

`trajectory/scores.tsv` is a file written by the hillclimb report builder in the `claude-api` skill's eval tooling. A custom results page, meaning an extra HTML view built in addition to the builder's `report.html`, takes its per-case scores from this file. Running the builder needs `node` or `bun`. When neither is available, the per-case scores are computed from `results.jsonl` in the same way the builder would compute them.